The random value that a connector's authorization server creates for each request from Claude does four jobs in sign-up with Claude (beta). It's the key under which the validated request is saved in the browser session. It becomes the `state` of your sign-in request to `auth.claude.com`. Your `nonce` and code verifier are stored under it. When the person returns, the `state` that comes back locates Claude's request. Carry the value in your pages as well, so that two open tabs stay separate.